**Getting moderation running quickly on a limited budget**

A team that needs to screen user posts soon, without spending heavily, has three broad options. Paying human reviewers incurs the highest costs. Building a traditional machine learning system is cheaper than that, but it demands ML specialists, substantial engineering effort and infrastructure. The third option is a large language model (LLM) such as Claude, which brings a sophisticated content moderation system into operation far sooner and for much less money.